The region in which a Claude API external key is used is chosen by the config's data residency geo, and `us` is the only geo supported. A request to `POST /v1/organizations/external_keys` can state it explicitly or leave it out. The optional parameter that holds this value, which also appears on the returned `ExternalKey` object, is `geo`.

```json
"geo": "us"
```